Located at https://www.anthropic.com/claude-haiku-4-5-system-card, the system card for Claude Haiku 4.5 covers two subjects: the safety evaluations of the model and the deployment decisions made for it. It is hosted on Anthropic's main website and concerns this one model, which was released on October 15, 2025. It is a different resource from the published system prompt, which is the prompt that Claude Haiku 4.5 uses on claude.ai and the Claude apps.